Before launching upload screening, a developer at a tutoring company wants the limits ready. Her server handles small worksheets quickly and struggles with large ones.

In Inference hooks for Claude Enterprise, file checks (in beta) have two values under **Check files**, and both can be set while that switch is still off.

* **File verdict timeout (ms)** accepts 1 to 10,000ms and defaults to 10,000ms. It covers the entire exchange with the AI security server, including sending the file frame (the message for a checked file). A slower verdict counts as an unreachable server.
* **Largest file size (MB)** takes whole numbers from 1 to 30 and defaults to 30. It can be lowered but never raised above 30, and 1 MB means 1,048,576 bytes.

She might enter 10 for the size, then click **Save changes** or press Enter. **Discard** drops an edit.